**Questions and Answers: MCP Server Cards and the Wider Discovery Landscape**

**Which MCP group works on making servers discoverable through common discovery mechanisms?**
The Server Card Working Group does. It is a Working Group of the Model Context Protocol (MCP), set up to define mechanisms that facilitate the discovery and usage of MCP servers. Its central subject is the MCP Server Card, a document in a standardized format that clients discover for a given server.

**Is its work limited to MCP itself?**
No. The mission also includes guidance on how MCP server discovery fits into broader AI standardization efforts around discovery.

**What does that outside coordination involve in practice?**
The group is to make a recommendation to the AI Card effort on how to interact with MCP Server Cards. AI Card is an external project, hosted at github.com/Agent-Card/ai-card.

**Can an AI Catalog link straight to an MCP Server Card?**
The group's charter does not settle this. It describes an ongoing discussion with the AI Card effort about whether such a direct link can be made and how it would work.

**Where is the experimental extension for Server Cards kept?**
Its GitHub repository is `modelcontextprotocol/experimental-ext-server-card`. It sits under the `modelcontextprotocol` organization and is distinct from the AI Card repository, which sits under `Agent-Card`.

**I want a catalog of MCP servers in general. Is this the group to ask?**
It is not. A general-purpose MCP server registry or catalog is owned by the Registry Working Group and is out of scope for the Server Card Working Group.